Not every tool has a connector that links it to Claude. When a connector is missing but the tool opens in a web browser, Claude can still get at it by working on the pages themselves, both reading what they show and taking actions on them. Claude in Chrome is what fills this gap, and it applies to anything that lives in a browser. Pages behind a login need a session that the user has already authenticated.